**"Create the directory" and "Store the connect token"**

"Create the directory" opens the rebuild of `data/` for a Docker Compose MCP tunnel in Claude Enterprise when no current backup exists. In the deployment directory, run:

```bash
sudo install -d -m 0700 -o 65532 -g 65532 data
```

The new directory gets mode `0700`, with `65532` as both owner and group. "Store the connect token" comes second: store your connect token again, but don't start the stack.